A long edge of 2,576 pixels became the image maximum on Claude Opus 4.7 as of April 16, 2026, up from 1,568 pixels. The larger limit was meant to help with document analysis, screenshot understanding, and computer use. It applied automatically, without any beta header, and an image might take up to about 3x the image tokens it took on prior models. Anthropic calls this capability high-resolution image input.